An agency owner serves a dozen clients, and no two of them use the same software for artwork, search research or newsletters. Before adopting a set of ready-made workflows, he wants to know whether they are written for one vendor's products.

The marketing plugin in Anthropic's GitHub repository anthropics/knowledge-work-plugins addresses this in its CONNECTORS.md file, which says that plugins are "tool-agnostic". They describe workflows in terms of categories, such as design, SEO and email marketing, rather than specific products. In the plugin files a category appears as a placeholder, such as `~~design` or `~~email marketing`, and it refers to whichever tool the user has connected in that category. A client whose newsletters go out through Klaviyo and another who uses Brevo both fall under email marketing, so the same workflow description covers the two of them.